**Marking a tool call as unfinished from PHP (Claude Messages API)**

A PHP application can answer a minutes-long tool call immediately and send the final result later, which is what async tools are for. The early answer adds `status: Status::RUNNING` to the arguments of `ToolResultBlockParam::with(...)`. That `Status` is `Anthropic\Messages\ToolResultBlockParam\Status`.

So that Claude can pause for up to 600 seconds at a time, the request declares the wait tool, whose full class name is `Anthropic\Messages\WaitTool20261101`:

```php
WaitTool20261101::with(maxWaitSeconds: 600)
```

For 10 retries per request, construct the Claude PHP client as `new Client(requestOptions: ['maxRetries' => 10])`.